**Discovering, calling and disconnecting in a synchronous Java MCP client**

Suppose a Java program wants New York's weather alerts from the Spring AI weather server, a Model Context Protocol (MCP) example on version 2025-11-25. Once its synchronous client has been initialized, it can ask which tools the server offers, invoke the `getAlerts` tool with the two-letter state code, and then end the connection.

```java
// mcpClient comes from McpClient.sync(stdioTransport).build()
mcpClient.initialize();
ListToolsResult toolsList = mcpClient.listTools();
CallToolResult alert = mcpClient.callTool(
  new CallToolRequest("getAlerts", Map.of("state", "NY")));
mcpClient.closeGracefully();
```

Discovery is `listTools()`, invocation is `callTool()` with a `CallToolRequest`, and shutdown is `closeGracefully()`.